`jwks_file` is a field of an `auth.issuers` entry, which describes one OpenID Connect issuer for single sign-on on a self-hosted Claude Managed Agents server. It takes the path of a JSON Web Key Set file and has no default. With the field set, the server reads signing keys from that file and never contacts the issuer.

```yaml
auth:
  issuers:
    - name: corp
      issuer_url: https://login.example.com
      audiences: [agents-server]
      roles:
        - group: engineering
          role: developer
      jwks_file: /etc/cma/corp-jwks.json
```